I missed part of Code with Claude and someone told me there was a session where they built and shipped a whole app on Google Cloud on stage. What was it supposed to cover?

That was "Building with Claude on Google Cloud," a Code with Claude session billed as "a live build from zero to deployed in thirty minutes." According to its listing, the app was a feedback app spanning five roles and the full software lifecycle, so the plan was to start from nothing and end with something deployed within the half hour. The listing also said attendees could test the finished app at the end of the session. A recording is offered on the session's page at claude.com.